The `HasUserProfileId` condition in Anthropic's Enterprise Frontier Safeguards (EFS) CloudFormation template for a customer-held Amazon S3 bucket chooses which external ID Anthropic must present to assume the stack's roles:

```yaml
sts:ExternalId: {"Fn::If": [HasUserProfileId, {"Fn::Sub": "anthropic-efs:${OrganizationId}:${UserProfileId}"}, {"Fn::Sub": "anthropic-efs:${OrganizationId}"}]}
```

When the UserProfileId parameter (a customer's ID starting with `uprof_`) has a value, `sts:ExternalId` must include it after the organization id. When the parameter is empty, the organization id alone follows `anthropic-efs:`. OrganizationId is the Anthropic organization id, not an AWS Organizations id.